The DrugBank plugin for Claude can track clinical pipelines. It does so by letting the user query trials on four attributes: phase, sponsor, recruitment status and intervention. Its Claude marketplace listing says these queries work across any therapeutic area. The trial data comes through DrugBank's Biopharma OS, which requires an active account, and querying through the connector is read-only.